A `403` or a `429` can come back when you resend a plugin create to test whether the first try was stored in Claude Platform's Plugins API. Neither is one of the two responses that this Create a plugin check interprets itself, which are success and `409 plugin_name_taken`. Handle the status as you would on any failed upload: fix the cause of the `403`, or wait out `retry-after` on the `429`. Every such response goes back to the general failed-upload table.